# Memo to a new Claude Console administrator: the web search switch

Congratulations on inheriting the organization's settings. This memo covers one of them: web search, the tool that lets Claude answer from current web content with citations.

You don't have to turn anything on. An organization has web search available unless an administrator disables it. The control is in the Claude Console at platform.claude.com/settings/capabilities, and the same place lets you limit the domains that web search reaches.

Warn the engineering teams before you disable it. From then on, any Messages API request that lists the web search tool is refused outright with a 400 `invalid_request_error` whose message says web search is not enabled. Developers won't receive a response with an error code tucked into a search result, because the request as a whole fails.

Developers also have domain controls of their own. In the Messages API they go on the tool entry:

```json
{
  "type": "web_search_20250305",
  "name": "web_search",
  "blocked_domains": ["untrustedsource.com"]
}
```

`blocked_domains` keeps results from the named sites out entirely. Its counterpart, `allowed_domains`, admits results from the named sites and no others. A tool definition picks one of the two lists, never both. Entries are bare domains written without a scheme, and a path is permitted, so `example.com` and `example.com/blog` are both well formed.

Teams on Claude Managed Agents get web search by default through the agent toolset. They put `allowed_domains` or `blocked_domains` on that toolset's `web_search` entry, which also takes `user_location` for localizing results. If such a team asks you where their domain list belongs, point them there.